Prefill support ends at Claude 4.6. Prefilling is the technique of writing the first part of the `Assistant` turn to set the response format, and it is not supported on Claude 4.6 and later models or on Claude Mythos Preview. Claude API code that targets those models has to control format differently. It can use structured outputs, the feature for schema-following JSON, on models that support it, or it can put the format instructions in the system prompt.